A solo developer who wants to pay for Claude Code as they go is best served by the Anthropic Console. An API key works for authentication, but it is not mandatory, because a Console sign-in without one is also accepted. Spending shows up in a usage dashboard, and access follows the countries Anthropic supports. Enterprise features are absent on this route, so an organization that wants team management or SSO (single sign-on) would look at Claude for Teams or Claude for Enterprise.